Owen generates short meeting summaries with Claude Opus 5.5 (`claude-opus-5-5`). He estimated how long a summary should be, set his length limit to just that size, and now sees some summaries cut off sooner than his estimate suggested.

The setting involved is `max_tokens` in the Messages API request, which limits how long a reply can be. On Claude Opus 5.5, that value also covers any thinking Claude does before it answers. A limit sized only for the visible summary leaves out that thinking, so Owen should choose a value with room for both the thinking and the reply.

He can confirm the cause on a streamed reply. A reply that reaches the limit still ends with the `message_stop` event, but its `stop_reason` is `max_tokens`, which he reads in the Anthropic Python SDK from `stream.get_final_message()` after the streaming loop ends.